**Q: I deleted `thinking: {type: "disabled"}` when moving from Claude Opus 5 to Claude Fable 5.2 and the 400 went away. Am I finished?**

Two things are left to check. First, look at `max_tokens`. It covers thinking plus response text, and Claude Fable 5.2 always has adaptive thinking on, so a value sized for the answer alone on Claude Opus 5 now has to fit both.

Second, find any code that reads the response by position. On Claude Fable 5.2, `thinking` blocks come first, so `content[0].text` can't be trusted to hold the answer. Select blocks by `type`, as in this Python, where `content` is the response's list of content blocks:

```python
# Before
answer = content[0].text
# After
answer = "".join(b.text for b in content if b.type == "text")
```